Each replica of the Claude apps gateway asks Postgres for connections, and together the replicas can request more than the database has left for the gateway. PostgreSQL turns away the surplus, and the remedy is sizing the connection pool until the combined number fits. To recognize the problem, look at a new replica's boot log or at `postgres connection closed` warnings from replicas already running. The text there is `sorry, too many clients already` or `remaining connection slots are reserved`.